Marta leads a data platform team and sorts her coding sessions into groups inside one long-lived project. She remembers a ceiling of a thousand and wonders whether she needs to stop grouping soon.

She has more room than she thinks. Claude Code is Anthropic's agentic coding tool, and in version 2.1.334 its VS Code extension changed the limit on grouped sessions from 1,000 to 10,000 per project. The count applies to each project.

The same release added a notice for the moment the ceiling matters. If Marta tries to add to a group and doing so would exceed the limit, the extension tells her. On 2.1.334 she can keep grouping sessions past the old 1,000 mark, up to 10,000 in that project.